**Q: On a self-hosted Claude Managed Agents environment, can I pass an uploaded file and a memory store together in `resources`?**

Only the memory store. Sessions on self-hosted environments accept `memory_store` resources and no other kind. The attachment itself looks exactly as it does for a cloud session, shown here in Python:

```python
session = client.beta.sessions.create(
    agent=agent.id,
    environment_id=environment.id,
    resources=[{"type": "memory_store", "memory_store_id": store.id}],
)
```

Check your platform first, though. On Claude Platform on AWS, and on Claude Models on Google Cloud (Anthropic managed), sessions on self-hosted environments can't use memory stores. The feature is in beta, and an entry with no `access` value attaches as `read_write`.